**Cucumber Studio MCP: what the server is and what it reaches**

Cucumber Studio MCP is a Model Context Protocol (MCP) server that appears in the Claude plugin marketplace, where its listing carries an "Add to Claude" button. It integrates with the Cucumber Studio API, and its purpose is to give large language models (LLMs) access to Cucumber Studio's testing platform. The listing's one-line summary reads: "MCP server for Cucumber Studio API integration - access test scenarios, action words, and execution data".

Four kinds of data come within reach of an AI assistant through the server. The assistant can retrieve test scenarios, action words, test runs and project information from Cucumber Studio. The listing describes the server's features as project management, scenario browsing, access to reusable test steps and test execution monitoring, and it says these come with comprehensive error handling and type safety.

The server exposes this data as named tools, each starting with the prefix `cucumberstudio_`. Two of them deal with projects:

```
cucumberstudio_list_projects
cucumberstudio_get_project
```

Three deal with scenarios:

```
cucumberstudio_list_scenarios
cucumberstudio_get_scenario
cucumberstudio_find_scenarios_by_tags
```

The verbs in the names differ between the two groups. Projects have a list tool and a get tool, while scenarios have a list tool, a get tool and a third tool whose name refers to finding scenarios by tags. No project tool in the listing has a tag-based name. These five tools line up with the first two features that the listing names, project management and scenario browsing.